Gareth, an operations analyst, opens Cowork in Claude Desktop on his work laptop while signed in to claude.ai, and it is refused at start. His company's administrators recently limited the machine to Amazon Bedrock.

The cause is the managed setting `allowedProviders` (Claude Code v2.1.285 or later), which lists the services a machine may reach Claude through. Desktop's Cowork on the user's machine counts as `"anthropic"` when signed in to claude.ai, so a machine list without that entry refuses it.

An administrator can let Cowork start by adding the entry to the machine's list:

```json
{
  "allowedProviders": ["anthropic", "bedrock"]
}
```

The change reaches beyond Cowork. Adding `"anthropic"` also opens the list to direct Anthropic sessions, meaning the Anthropic API on Anthropic's own host through a claude.ai or Console sign-in or an API key. Pairing it with `forceLoginMethod` or `forceLoginOrgUUID` restricts the sign-in.